Grant writers at small nonprofits load a funder's lengthy guidelines into a drafting assistant on Claude Fable 5.2, then spend 15 minutes gathering budget figures before asking the next question. The developer wants the guidelines to stay cheap to reuse across those breaks.

Prompt caching stores the repeated prompt prefix for 5 minutes by default, or for an hour at a 2× write price instead of 1.25×. On Claude Fable 5.2, Claude Fable 5.1 and their Mythos counterparts, a cache read costs only 0.025× base input price, so a miss is far more expensive relative to a hit, and a read is nearly free. For 5-60 minute gaps, the cheaper route is usually the default TTL (entry lifetime) plus a keep-alive: re-sending the previous request with `max_tokens: 0` shortly before expiry. That advantage fades when pauses regularly approach an hour.